An astronomy club's observing-night planner records a step named "build_plan" and awaits Claude inside it. The developer wants the Claude call displayed as a child of that step and has registered only a tracer provider so far.

The piece still needed is a context manager. In OpenTelemetry, a span is the timed record of one operation, and the context manager is what lets the spans of the Anthropic TypeScript SDK nest under the application's spans. The class to use is `AsyncLocalStorageContextManager`, which comes from `@opentelemetry/context-async-hooks`:

```typescript
import { context } from "@opentelemetry/api";
import { AsyncLocalStorageContextManager } from "@opentelemetry/context-async-hooks";

context.setGlobalContextManager(new AsyncLocalStorageContextManager());
```

This line goes into the same startup code that registers the tracer provider. With it in place, an SDK call made from inside the "build_plan" span can appear beneath that span.